**What are my options for scoring Claude's answers in an eval?**

I've got a pile of outputs and reference answers. How do people usually turn those into scores?

Three grading methods are common, according to the Claude Cookbook recipe "Building evals" (March 3, 2024). Code-based grading applies standard code, mostly string matching and regular expressions, to the outputs. Human grading has a person compare each output with the golden answer (the reference answer) and assign a score. Model-based grading uses Claude itself as the grader, directed by a grader prompt that you write. The recipe rates code-based grading as the best where an eval allows it, and it advises mostly avoiding designs that need human grading because of the time and expense.